**Q: If I ask for Sora 2 in QuickDesign's UGC workflow because I like its sound, I lose the audio-reference feature, correct?**

Correct. The UGC video pipeline in the QuickDesign skill (anthropics/claude-plugins-community) defaults to `seedance-2.0-r2v`, Seedance 2.0 reference-to-video, whose `audio_urls` audio reference locks the voice character across segments. The pipeline names `sora2-i2v` as the model to use when the user explicitly wants Sora 2 audio quality for a cinematic single shot of 4, 8 or 12 seconds. The skill says Sora 2's native mix is cleaner. However, `audio_urls` is not available on `sora2-i2v`, so the voice-continuity strategy changes. Per-model details are in the card `../models/sora2-i2v.md`.